**Q: In the Zoom plugin's `RecordingSession` example, which objects hook up the audio and video, and at what resolution?**

Audio goes through an audio helper and video through a renderer set to 720p. In `RecordingSession::start()`, from the Meeting SDK Bot (Linux) guide in the partner-built Zoom plugin (anthropics/knowledge-work-plugins repository), these lines run after `StartRawRecording()` succeeds:

```cpp
audioHelper = GetAudioRawdataHelper();
audioHelper->subscribe(&audioDelegate, true);

createRenderer(&videoRenderer, &videoDelegate);
videoRenderer->setRawDataResolution(ZoomSDKResolution_720P);
videoRenderer->subscribe(activeUserId, RAW_DATA_TYPE_VIDEO);
```

`GetAudioRawdataHelper()` supplies the `IZoomSDKAudioRawDataHelper`, which is subscribed with the audio delegate and `true`. For video, `createRenderer` fills in an `IZoomSDKRenderer` using the video delegate. The resolution is set to `ZoomSDKResolution_720P` first, and the renderer then subscribes to `activeUserId` with the type `RAW_DATA_TYPE_VIDEO`.